Hana has installed the partner-built Zoom plugin from anthropics/knowledge-work-plugins and is looking through its slash workflows, such as `/start` and `/debug-zoom`, for an Android one she can type. She builds a field-service app and needs technicians to enter calls from their phones. She finds no such command.

The Android guidance is in the zoom-meeting-sdk-android skill, and its front matter marks it `user-invocable: false`, so it is not something she calls directly. It lists trigger phrases:

```yaml
user-invocable: false
triggers:
  - "meeting sdk android"
  - "zoom android sdk"
  - "android default ui"
  - "android custom ui"
  - "join meeting android"
  - "start meeting android"
```

These six triggers describe the topics the skill is meant for: the Zoom Meeting SDK on Android, its default and custom interfaces, and joining or starting meetings. Hana's need lines up with "join meeting android".